**Q: My app needs user logins and I was going to use Clerk. Is there something in the Claude marketplace for that?**

Yes. Clerk has a plugin listing in the Claude marketplace at claude.com/marketplace/plugins/clerk. Its tagline is "Add authentication, organizations, and billing", and the listing says that developers can add Clerk authentication to their app directly through Claude. Authentication covers the login side that you are asking about, while the other two words in the tagline point to the plugin's wider scope: organizations for multi-tenant B2B apps, and billing. The listing page has an "Add to Claude" link, which opens in a new tab.